**Matching genes between reference and query**

"CRITICAL: Use same genes as reference" is the comment that governs how new data is readied for cell type prediction with scANVI. Meeting it takes three actions. The query is limited to the reference's genes through `adata_ref.var_names`. Any reference gene that the query lacks is filled in with zeros, then concatenated and reordered to follow the reference:

```python
from scipy.sparse import csr_matrix

zero_matrix = csr_matrix((adata_query.n_obs, len(missing_genes)))
```

Lastly, the counts are stored in `layers["counts"]`. The warning appears in the query preparation step of the label transfer reference in the scvi-tools skill, within the bio-research plugin of Anthropic's knowledge-work-plugins repository.